**Q: I've got RTMS working for Zoom meetings and I'm adding webinars. Will the payload carry a separate webinar ID field?**

No, the payload ID stays the same. Webinar events in Zoom Realtime Media Streams (RTMS) use `meeting_uuid`, the very field used for meetings; the `zoom-rtms` skill in the partner-built Zoom plugin for Claude marks it "(same!)" in its product table. The event names do change: webinars use `webinar.rtms_started` and `webinar.rtms_stopped`, where meetings use `meeting.rtms_started` and `meeting.rtms_stopped`. The app type also carries over, because webinars use a General App just as meetings do.